A work-product header on each output, a source citation or a flagged state in each cell, and a summary stating outright that verification is required: these three rules govern the review grids built by one skill in Anthropic's claude-for-legal corporate-legal plugin. Under them, no cell is meant to stand with neither evidence nor a flag. They are output safeguards of `tabular-review`, the skill that extracts data points from batches of documents.